A freelancer's coding agent on the Claude Messages API drops unusable replies, then rebuilds the last `user` message from scratch when a background test run reports back. The rebuild sometimes loses information.

With async tools, a response left out of `messages` means the last `user` message is still the end, so a call's new result goes there. Only that call's block changes. The other blocks stay, including the answer to a wait call, because it says how that wait ended.

Suppose Claude answers job 12's first running result (`status: "running"`) with an empty response, and the job then finishes. The final result replaces that block and keeps the job ID:

```json
{
  "role": "user",
  "content": [
    { "type": "tool_result", "tool_use_id": "toolu_01", "content": "Job 12: 227 passed, 1 failed: test_login" }
  ]
}
```

Requests that send `thread` have limits to check before changing an earlier message.